`ASK`, a value of `BetaManagedAgentsAgentEvaluatedPermission` in the Anthropic Java SDK's beta API, is what a tool-use event reports as its evaluated permission when the call is on hold until the client decides. Claude Managed Agents pauses a tool call this way in two cases: under `always_ask`, and under `auto` when no determination was made. A Java client spots either case by reading the permission from the event.

```java
var ask = Optional.of(BetaManagedAgentsAgentEvaluatedPermission.ASK);
var call = event.asAgentToolUse();
boolean paused = call.evaluatedPermission().equals(ask);
```